**Transports, large data and permissions in the Model Context Protocol**

The Model Context Protocol (MCP) connects two sides. An AI agent or chatbot such as Claude implements an MCP client, and an application such as Notion or Figma exposes its tools and data through an MCP server. Anthropic's October 31, 2025 introduction to MCP says that the standard uses efficient protocols, and it describes how client and server are connected and how large amounts of data are handled.

The transport, meaning the way messages travel between client and server, depends on where the server runs. Local servers use Stdio transport, which provides minimal overhead. Remote servers use Server-sent events (SSE) and Streamable HTTP, which maintain persistent connections.

Large volumes of data are addressed in two ways. Response streaming prevents timeouts on large data operations. The protocol also supports pagination, filtering and partial responses, three features that let it handle large datasets efficiently.

Access is governed by permissions. Each MCP server requests specific permissions to allow Claude to access it. The decision belongs to the user, who can approve or deny the access and can revoke the permissions at any time afterward.

In short, Stdio serves local servers, SSE and Streamable HTTP serve remote ones, streaming and the dataset features deal with size, and per-server permissions stay under the user's control.